**New to this: how should I give sessions Cloud Storage and BigQuery access via the self-hosted Agent Proxy?**

Sessions' calls through a `gcp_access_token` entry in the secrets file run as the proxy's own Google Cloud identity, so scope that identity's data access narrowly. Grant access one bucket or dataset at a time, and leave out admin roles.

If sessions are to run BigQuery queries, the identity additionally needs BigQuery Job User on a project. For every bucket that sessions can write to, turn on two settings: uniform bucket-level access and public access prevention.